Earning "kept" in a measured latency search on a Claude API workload means that a change, measured alone against the current setup, did its job. The test depends on the kind of change. An ordinary change has to produce a shorter wait on the chosen metric. A change that is a limit is assessed on whether quality held, together with how many tasks it ended and what the new worst case is. Any cost in quality or money is noted as well.